Rafael is adding a helper to Anthropic's official C# SDK that should behave differently depending on what the chosen model can do. His first draft checks whether the model's name begins with a certain string.

CLAUDE.md, the contributor guide in anthropics/anthropic-sdk-csharp, lists this as a common mistake: don't infer capabilities from model IDs by branching on model-name lists or prefixes. Such checks go stale on the next launch. They also fail to match the spellings used on Bedrock, Vertex and Foundry, or custom deployment names. Rafael should expose an explicit option instead, or just send the request.

The guide accepts two precedents, both exact-match tables mirrored verbatim from the other SDKs: the thinking-enabled deprecation warning and the non-streaming token limits.